# Handoff note: the Go, Java and C# services that call Claude on Bedrock

You are inheriting three services that call Claude Opus 4.6 through Amazon Bedrock's `bedrock-runtime` endpoint with Anthropic's SDKs.

**Credentials.** The Go and Java services hold no keys in code. Both build their client from the default AWS credential provider chain. Go does it with `anthropic.NewClient(bedrock.WithLoadDefaultConfig(context.Background()))`, and Java with `AnthropicOkHttpClient.builder().backend(BedrockBackend.fromEnv()).build()`. The C# service throws an exception if AWS credentials aren't configured:

```csharp
using Anthropic.Bedrock;
using Anthropic.Models.Messages;

AnthropicBedrockClient client = new(
    await AnthropicBedrockCredentialsHelper.FromEnv()
    ?? throw new InvalidOperationException("AWS credentials not configured.")
);

var response = await client.Messages.Create(new MessageCreateParams
{
    Model = "global.anthropic.claude-opus-4-6-v1",
    MaxTokens = 256,
    Messages = [new() { Role = Role.User, Content = "Hello, world" }],
});
```

**Routing.** All three pass `global.anthropic.claude-opus-4-6-v1`, and the `global.` prefix targets the global endpoint. We chose it because it is the recommended type: requests go dynamically to regions that have capacity, which maximizes availability and uptime, and it suits applications whose data residency is flexible, as ours is. The other type, a regional (CRIS) endpoint, guarantees routing through specific geographic regions and is the required choice for data residency and compliance requirements.

**Price.** The global endpoint adds no premium. A regional endpoint would cost 10 percent more, a premium that applies to Claude 4.5 and later models outside AWS GovCloud.

**SDK versions.** Leave the version pins in place. The latest SDK sends API version `2026-10-21` by default, including through Bedrock. Models numbered 4.6 or lower don't support that version there, and requests that send it can return a 400 error.